**`connected` doesn't rule out a `403`**

`connected` is the status of an active linked billing connection (Claude Platform OAuth, beta), but requests can still receive 403 `user_profile_billing_not_authorized` under it. There are three possibilities:

- **New connection:** it normally works immediately but can need about 10 seconds after the code exchange. Let that time pass, then resend once.
- **Old token:** the request carries the access token of an earlier connection. Use the new connection's token.
- **Neither:** pass the ID of a refused request to Anthropic support, or to your Anthropic account team if you have one.